**The HTML documentation comment in the plugin-dev command template**

The documentation comment in the command template of the plugin-dev plugin's command-development skill is an HTML comment placed inside a Claude Code slash command file. It opens with four metadata fields, shown here with the template's placeholder values:

```markdown
<!--
COMMAND: command-name
VERSION: 1.0.0
AUTHOR: Team Name
LAST UPDATED: 2025-01-15
```

Eight labeled sections follow before the comment closes, in this order: PURPOSE, USAGE, ARGUMENTS, EXAMPLES, REQUIREMENTS, RELATED COMMANDS, TROUBLESHOOTING and CHANGELOG.